**A mail client on the desktop changes what needs approval**

If Claude can reach a mail client, a single click or key press might send a message. Your approval code won't be told that. In the beta computer toolset of the Claude Python and TypeScript SDKs, it learns the name of the tool and the call's input, and the screen is never part of that. "Send" therefore looks like any other `left_click`, `type` or `key` call. Take stock of which applications are within reach, work out which tools could cause real effects in them, and gate those tools in the `confirm` callable.